One student's session in a chemistry homework helper keeps being answered by the second-choice model, and each turn uploads the entire history. The Python developer would be happy to let that session simply stay on the model that is answering.

With message threads (beta, header `message-threads-2026-08-12`) and server-side fallback on the Claude API, the API stores none of the turns that a fallback model writes. While a fallback model keeps answering, the SDK thread helper therefore sends the full conversation in a new create request on every turn. It goes back to continue requests after a response from the requested model.

Moving the session is the developer's job. Start a new thread from `thread.params`, set `model` to the `model` in the `fallback_message` entry of `usage.iterations`, and leave `fallbacks` out. Use parameters that this model accepts. The API stores that thread at once, and it stays on the fallback model.